# How to get local files into a Claude Managed Agents session

Claude Managed Agents runs an agent inside a container that starts when you create a session. These steps use the Python SDK's `client.beta` namespace and assume that `agent` (the reusable model, prompt and tool config) and `env` (the container template) already exist.

**1. Upload each file through the Files API.** Pass a tuple of filename, bytes and content type. The call returns a file object, and its ID is what the session needs.

```python
from pathlib import Path

FIXTURE = Path("example_data") / "iterate"

calc_file = client.beta.files.upload(
    file=("calc.py", (FIXTURE / "calc.py").read_bytes(), "text/x-python")
)
test_file = client.beta.files.upload(
    file=("test_calc.py", (FIXTURE / "test_calc.py").read_bytes(), "text/x-python")
)
```

**2. List the IDs in `resources` when you create the session.**

```python
session = client.beta.sessions.create(
    environment_id=env.id,
    agent={"type": "agent", "id": agent.id, "version": agent.version},
    resources=[
        {"type": "file", "file_id": calc_file.id, "mount_path": "calc.py"},
        {"type": "file", "file_id": test_file.id, "mount_path": "test_calc.py"},
    ],
    title="Get the tests green",
)
```

This one call pairs the agent with the environment, mounts both files and brings up a fresh container. Whatever `resources` lists is in the container before the agent begins. The field is not limited to single files, since it can also clone a GitHub repo.

**3. Tell the agent where the files are.** A mounted file appears at `/mnt/session/uploads/<mount_path>`, so the two above are `/mnt/session/uploads/calc.py` and `/mnt/session/uploads/test_calc.py`.

**4. Plan for the read-only mount.** The uploads directory cannot be edited. The agent has to copy a file to a writable directory, such as `/mnt/user` or `/tmp`, before changing it.

**5. Name the output location.** Anything you want to retrieve later belongs in `/mnt/session/outputs/`. A task for these two files would ask the agent to copy them into `/mnt/user`, work on `calc.py` there, and write the finished version to `/mnt/session/outputs/calc.py`.